**Decision Guide: When a Strip Profile Quadrant Is Too Empty or Too Full**

The fsi-strip-profile skill, found in the investment-banking plugin of Anthropic's anthropics/financial-services repository, builds company profile slides divided into quadrants. Its #1 goal is maximum information density: every quadrant is filled to capacity so that a busy executive grasps the whole company story in 30 seconds.

**If a quadrant looks sparse,** add material. The skill suggests segment breakdowns with percentages, geographic revenue splits, customer concentration, recent contract wins with dollar values, guidance versus consensus, or insider ownership %.

**If bullets feel vague,** pack them. Merge related facts, as in "HQ: Austin, TX; Founded: 2003; 140K employees". Write "$50B revenue" and not "large revenue". Supply context such as an industry average, and include year-over-year changes and percentages.

**If spacing looks uneven,** check the structure. A header and its bullets belong in the same textbox, with `space_after = Pt(6)` after the header and `Pt(3)` between bullets. Gaps should not be hardcoded.

**If content overflows,** the spacing principles say to lower the font by 1pt rather than remove content.

**If the rendered slide shows overlap or cutoff,** apply three remedies in sequence. Start by reducing font size 1-2pt, next shorten the text, and then adjust positions or container sizes. Re-render and check again until everything fits cleanly.

**To decide whether a slide has such a problem,** use the mandatory visual review. It covers colliding text, truncated text, charts outside their containers or with hidden axis labels, and bleed between quadrants. Named trouble spots include table rows hitting the text below, clipped x-axis labels, overlapping titles or legends, and footer/source text touching main content.